**Reading a score between -1 and 1 for two embeddings**

Two embedding vectors aimed in opposite directions are very different and score -1.0. A perpendicular pair is unrelated and scores 0.0, while a pair aimed exactly the same way is very similar and scores 1.0. Every score falls between -1 and 1. When a retrieval-augmented generation (RAG) application looks for the document chunk to hand to Claude, its vector database compares the query's vector with each chunk's vector on this scale, which is called cosine similarity.